An organization may want to know which campaigns, countries and traffic sources bring in its donations, who its top supporters are, how giving in one period compares with another, or how recurring giving and retention are holding up. Fundraise Up says that all of these questions can be explored in an AI chat through its plugin in the Claude marketplace, called Fundraise Up for Organizations.